Stored events at a construction software vendor are full of empty strings and `null` placeholders, and the few fields that the converter did not know were renamed `extra_1` and `extra_2`. Nobody remembers what those held.

Two rules in Anthropic's mapping from Compliance API Security posture activities to the Open Cybersecurity Schema Framework (OCSF 1.6.0, an open security event schema) cover this. First, any field without an OCSF attribute goes in the `unmapped` object under its Activity Feed name, meaning the name that it has in the activity. That includes fields the handler does not recognize. Second, when a field is absent or `null`, the OCSF attribute is left out altogether.

```json
{
  "unmapped": {
    "action": "attested",
    "organization_id": "org_01JuY4bkwkH1x4PodBJaWmh2"
  }
}
```

This excerpt keeps the original names. The activity behind it has no `previous_status` value, so no such key appears.